`call_queue_policy` is the name that three Zoom Phone granular OAuth scopes have in common in the scopes reference of the Zoom plugin, a partner-built Claude plugin in anthropics/knowledge-work-plugins. `phone:write:call_queue_policy` belongs to Add a policy subsetting to a call queue, `phone:update:call_queue_policy` to Update a call queue's policy subsetting, and `phone:delete:call_queue_policy` to Delete a CQ policy setting. All three are listed with an `:admin` or `:master` suffix.